**`allowedTools` / `allowed_tools` (Claude Agent SDK)**

`allowedTools` (TypeScript) and `allowed_tools` (Python) name the Claude Agent SDK option that determines which tool calls are pre-approved. Its value is a list of tool names. The list does not remove anything from the agent: a tool that is missing from it stays available. This Python configuration pre-approves three tools:

```python
options = ClaudeAgentOptions(
    allowed_tools=["Read", "Glob", "Grep"],
)
```